Two kinds of gain can appear while hill-climbing a Claude-powered app, that is, improving it in rounds against a fixed eval. One shows up on the cases read along the way, and it only reflects the working process. The other is how far the test-set result moved from where the app started. In the `/claude-api hillclimb` workflow, this second figure, the test-set delta, is the outcome that counts.